A startup's architect, Leo, wants his many small lookup tools to ask users clarifying questions while any server in the load-balanced pool can handle any request.

That is the goal of SEP-2322 (Multi Round-Trip Requests), a Model Context Protocol (MCP) proposal created 2026-02-03. It sets out to make server-initiated requests inside a client-initiated request cheaper in the common case: an ephemeral tool, one with no accumulated server-side state, in a horizontally scaled, load-balanced deployment. The solution must not depend on an SSE stream, a persistent storage layer or stateful load balancing. Dependencies between requests therefore have to go, and a server must be able to process each request using only the information present in that request.

The new approach replaces the earlier way of sending server-initiated requests, which is a breaking change. The SEP is Final and historical; the current MCP specification is authoritative.